**Why users copy and paste a value after signing in to Claude for Microsoft 365**

After authorizing an MCP connector or signing in with Google for Vertex AI, a user of the Claude for Microsoft 365 add-ins sees a Copy button and an instruction to paste the value into the add-in inside Office. Nothing on the server side keeps the authorization code, passes it along or trades it for a token. All the page does is read `code` and `state` from its URL and present the value for copying. This static page is the OAuth callback page served from `pivot.claude.ai`.